**Claude and other AI models, as Stairwell compared them**

The cybersecurity company Stairwell selected Claude for two key advantages: it could process massive amounts of security data, and it understood complex technical information without extensive guidance. The comparison below reports Stairwell's experience as told in Anthropic's case study and by Ben Smith, Stairwell's VP of Engineering. The case study identifies neither the other models nor the Claude version used.

| Question | Other AI models | Claude |
|---|---|---|
| What must the model be told about the data? | Detailed guidance about data structure and the specific fields to extract | The team did not have to supply the schema of its response |
| What prompting was involved? | Complex prompting was required | Simple instructions delivered better results |

**Volume of data.** A context window is the amount of text that a model can take in at once. Smith said, "The context window is so much larger. We can literally take our API responses which were pretty big—probably 30-40,000 characters—and just paste it into Claude."

**Knowledge of structure.** A schema describes how a piece of data is organized. In Smith's account, "We didn't have to tell Claude the schema of our response. We just pasted the API call results into it and said 'Can you summarize this in English?' and it does a really good job."

**Wording of the request.** The instruction that worked best was a short one. As Smith put it, "The best prompt for Claude was 'Can you summarize this for me?'"